Once a Model Context Protocol (MCP) feature has been deleted from `draft`, the next Current specification revision will ship without it, and implementations targeting that revision MUST NOT depend on it. Anyone who still needs the feature's definition can find it in the last revision that contained it, which keeps documenting it as a Final (superseded) revision. SEP-2596, created on 2026-04-17, names this feature state Removed.